**Code review: a Python configuration module for Claude Opus 4.7**

A pull request adds these constants for a service that calls Claude Opus 4.7 on several platforms:

```python
MODEL_IDS = {
    "claude_api": "claude-opus-4-7",
    "foundry": "claude-opus-4-7",
    "bedrock": "claude-opus-4-7",
    "bedrock_runtime": "claude-opus-4-7",
}
CACHE_READ_SHARE = 0.10  # used for every Claude model
```

**Comment 1: the Bedrock IDs are wrong.** The bare string `claude-opus-4-7` is correct for the Claude API and Microsoft Foundry. It is also the ID on Claude Platform on AWS and on Claude Models on Google Cloud, whether Google managed or Anthropic managed. Amazon Bedrock uses `anthropic.claude-opus-4-7`, and Amazon Bedrock (bedrock-runtime) uses `global.anthropic.claude-opus-4-7`.

**Comment 2: one cache read share does not cover all models.** A cache read is the charge for prompt tokens served through prompt caching, expressed here as a share of the base input price. Ten percent is right for Opus 4.7, where a read is $0.50 per million tokens. Claude Opus 5.6, Opus 5.5, Sonnet 5.6 and Sonnet 5.5 charge 5%. Claude Fable 5.2, Fable 5.1, Mythos 5.2 and Mythos 5.1 charge 2.5%. The estimate should be tied to the model.

**Comment 3: cache writes are missing.** Opus 4.7 bills $6.25 per million tokens for a 5-minute write and $10 for a 1-hour write.

The revised version:

```python
MODEL_IDS = {
    "claude_api": "claude-opus-4-7",
    "foundry": "claude-opus-4-7",
    "bedrock": "anthropic.claude-opus-4-7",
    "bedrock_runtime": "global.anthropic.claude-opus-4-7",
}
OPUS_4_7_CACHE_USD_PER_MTOK = {"write_5m": 6.25, "write_1h": 10.00, "read": 0.50}
```